A construction firm's procurement agent can place material orders through a supplier's MCP server. The plan is to let every site foreman chat with the agent and to connect two more suppliers next month.

The agent runs on self-hosted Claude Managed Agents with workload authorization grants (beta), through which the server obtains an OAuth access token for each agent. The plan raises two trust questions.

**Who can reach the sessions?** Whoever can start or message an agent's sessions uses that agent's access. Each foreman who can message the procurement agent is using its ordering access.

**Who operates the MCP servers?** An MCP server can use each token it receives, or pass it on. It can also write a token into a tool result, and the tool result joins the session history. The firm should list a supplier's MCP server only if it trusts that server's operator.